# Two Engineers Talk Through the Limits of Claude's Web Tool Controls

Priya was showing Tom the safeguards on the Claude API's web search and web fetch tools, which Anthropic runs server-side.

**Tom:** Are these tools eligible for Zero Data Retention, or ZDR?

**Priya:** The basic versions are, meaning `web_search_20250305` and `web_fetch_20250910`. From `_20260209` on, they aren't by default. Those versions add dynamic filtering, which filters search results by running code execution internally, and that step is the reason.

**Tom:** So anyone who needs ZDR stays on the basic versions?

**Priya:** That's one route. The other is a `_20260209` or later version with `"allowed_callers": ["direct"]` on the tool, which switches dynamic filtering off.

**Tom:** And then nothing is kept anywhere?

**Priya:** Not quite. When Claude fetches a page, the site's publisher might retain any parameters passed to the URL, even in a ZDR-eligible setup.

**Tom:** I could limit the sites with `allowed_domains`. Can my request list override the organization's settings in the Claude Console?

**Priya:** It can't widen them. An entry outside the organization's allowed list triggers a validation error. If your allowed list names a domain the organization blocks, you get a `400` that tells you which entries conflict.

**Tom:** Is reading a list over enough to trust it?

**Priya:** No, because Unicode homographs can slip past the filters. Write `аmazon.com` with a Cyrillic `а` and it looks exactly like `amazon.com`, yet it is another domain. Keep allow and block lists to ASCII-only names, and audit what is already in them for non-ASCII characters.